To get a valid tool schema that respects Anthropic's best practices, you can give Claude your function's code, attach Anthropic's tool use documentation, and state both goals in the request. For example, with a Python function such as `get_current_datetime` pasted into the message, a suitable prompt for producing its Claude API tool schema is: "Write a valid JSON schema spec for the purposes of tool calling for this function. Follow the best practices listed in the attached documentation." The exact words can vary.